Priya runs developer tooling for a logistics company where about sixty engineers use Claude Code, Anthropic's agentic coding tool. She wants the company to decide how hard Claude works on a task, instead of leaving that choice to each engineer's terminal.

That choice is called the effort level, and a user sets it with the `/effort` command. Claude Code 2.1.340 added a way for admins to fix it: `lockedEffortLevel`, a setting in managed settings, the settings that admins control for their organization. According to the 2.1.340 changelog, it exists so that admins can lock the effort level for their organization.

Priya therefore sets `lockedEffortLevel` in her company's managed settings. The setting arrived in 2.1.340, so that is the release she looks for when she plans the change.